A product owner with an accepted request for a front-end change can go from idea to build in three moves: create a mock from the intent.md file that describes the request, iterate on the mock, and export it for building. The export goes to Claude Code. The mocking and iteration take place in Claude Design, which is in beta. This sequence comes from Claude Academy's AI-native SDLC playbook and starts only once intent.md has been accepted.